**The TypeScript LSP Plugin for Claude Code**

TypeScript LSP is one of the plugins offered in the Claude plugin marketplace on claude.com. Its listing sums it up as a "TypeScript/JavaScript language server for enhanced code intelligence," and its job is to give Claude Code language server capabilities when the work at hand is TypeScript or JavaScript development. A language server, in this setting, is the component that analyzes a project's code and supplies information about it, such as where a name is defined or where an error occurs.

Three navigation and analysis features are named for the plugin. Go-to-definition leads from a use of a function or other name to the place where it is defined. Find references works in the other direction, gathering the places where a given name is used. Real-time error checking reports problems in the code. All three reach across an entire project rather than stopping at a single file.

The listing makes a comparison to describe the scope of these features: it says the language server integration offers the same code intelligence features a developer would expect from a full IDE, that is, a full integrated development environment. That description is the listing's own characterization of the plugin.

The marketplace page also records how widely the plugin had been adopted. It showed 212,522 installs for TypeScript LSP.